**Replacing the morning screenshot**

Every weekday, Kwame, an operations lead at an online furniture shop, opens a dashboard, takes a screenshot of yesterday's figures and pastes it into Slack before standup. When he is on holiday, nobody does it.

Because the team checks the same numbers every morning, Kwame can schedule the post with Claude Tag. One Slack message sets up the recurring metrics report:

```text
@Claude every morning at 8, post yesterday's key metrics as a chart with a two-line summary of anything unusual.
```

He pastes it in the channel where the metrics get discussed, and the chart and summary arrive on that schedule. Figures that come from a data warehouse, such as BigQuery or Snowflake, require the channel to have a data warehouse connection, which runs the queries behind each chart.